**Got sample prompts for problem sets, revision and exams?**

Claude Academy's AI Fluency for Students course offers examples of what it calls study protocols, which are specific approaches you give Claude or another AI learning partner for different learning needs. Three of them match your list:

- Problem-solving: "Guide me with hints and questions, don't solve it for me"
- Concept review: "Test my understanding with progressively harder questions"
- Exam prep: "Quiz me and explain why wrong answers are wrong (and why correct answers are correct)"

The course presents these as examples, and it has you develop approaches for your own needs. Each one keeps the AI in a tutoring role, where it hints, tests or quizzes and you produce the answers.